**Guarding a truncating resume against losing too much**

A truncating resume with `resumeSessionAt` discards part of a session, and a caller may intend to lose one specific turn only. Release 0.3.223 of the Claude Agent SDK for TypeScript provided a safeguard: the caller names the turn it means to drop, and the CLI declines to resume when anything else would be thrown away. The option that carries this declaration is `resumeDropsTurn`.